# Code review: finishing `weather.py`, a Python MCP server

These comments concern a draft Model Context Protocol (MCP) weather server built on the Python MCP SDK 2.4.0 or higher, compared with the weather server in the MCP tutorial.

**1. Return type.** The draft returns the `Forecast` model alone, which sends the model's JSON as the text. The tutorial's tools return hand-formatted text in `content` for the model to read, plus matching JSON in `structured_content` for applications, shaped by the tool's output schema. To do the same, build a `CallToolResult` and change the annotation:

```python
) -> Annotated[CallToolResult, Forecast]:
```

The SDK reads this as a statement that the tool constructs the `CallToolResult` itself and that `Forecast` describes the structured part.

**2. Failure paths.** The tutorial's `get_forecast` takes the forecast URL from `properties.forecast` in the National Weather Service points response, fetches it, and trims the periods to the next 5. It checks three things along the way: the URL, the forecast data and the periods. The draft checks none of them. Raise an error for each, for example:

```python
if not forecast_data:
    raise ToolError("Unable to fetch detailed forecast.")
```

A `ToolError` arrives at the client as a tool result flagged as an error, so the model learns what went wrong.

**3. Entry point.** Nothing in the draft starts the server. Add this at the bottom, where `mcp` is the server object that the tools are registered on:

```python
def main():
    mcp.run(transport="stdio")


if __name__ == "__main__":
    main()
```

With the STDIO transport, anything written to stdout corrupts the JSON-RPC messages, so the draft's `print()` calls must go. The `logging` module writes to stderr and is safe.